The compliance-check skill in Anthropic's Legal Productivity Plugin gives identical response timelines for data subject requests under GDPR (the General Data Protection Regulation) and UK GDPR, the United Kingdom's post-Brexit version. According to the skill, a substantive response is due within 30 days, and the period can be extended by 60 days with notice. It lists the initial acknowledgment deadline as not specified for both, adding that best practice is to acknowledge promptly. The skill advises verifying current requirements with authoritative sources.